Three hours, one person and a single session produced an AI enablement hub for HubSpot's blog team, and the hub drew rave feedback within the same week, by its builder's account. Tim B., HubSpot's Principal AI Technical Specialist, said work that used to run for multiple weeks across several teams now typically shrinks to a few hours. The tool behind the build was Claude Cowork, and Tim B. told Anthropic the result was much better in quality than it would have been without it.